A solo attorney advising an app company has abandoned setup wizards before, when a single "question" unfolded into a wall of nested items. The product-legal plugin in Anthropic's claude-for-legal repository guards against that in its cold-start-interview skill. Claude is limited to 2-3 questions per turn, and the limit counts answerable prompts, including subparts. One question with 5 subparts counts as 5 questions and breaks the limit.

The skill gives a practical test: can the user answer without scrolling? If the questions don't fit on one screen, there are too many. It also prefers structured tap-through questions where possible, because they don't require scrolling or typing. The attorney should therefore see short batches, with tap-through options where a question allows them.